**Q: What does Claude Code do when an MCP OAuth response comes back naming a different issuer than expected?**

It fails the sign-in. On the v2 client runtime, which Claude Code v2.1.323 or later uses for all Model Context Protocol (MCP) connections, an OAuth sign-in whose authorization response names an unexpected issuer doesn't complete.

The exception is compatibility mode, started with `MCP_SDK_GENERATION=v1`. There the sign-in continues despite the unexpected issuer. That carries a real risk: a sign-in can complete during an authorization server mix-up attack, and your credentials can cross the network unencrypted. If you set the variable, remove it as soon as your servers work without it.